`display` values for thinking in the Claude API all lead to the same charge for thinking. Billing covers the full thinking that Claude does before it answers, whether the response shows thinking text or hides it. Choosing `"omitted"`, the value under which the API sends no thinking text ahead of a streamed answer, can help the answer start sooner, but it saves no money.